**Import as my own and Import sessions only**

**Import as my own** and **Import sessions only** are the answers Claude Desktop offers when it asks whether a zip file is your own export. The question comes up while you import an export zip file in Claude for Government. **Import as my own** is the choice for a file that you exported yourself. **Import sessions only** is for a file that someone else made.